**Q: Will the AI features in my Claude artifact work for a client I invite by email?**

Don't count on it. For people invited from outside your organization (email invitations are in beta on Pro, Max, Ultra, Team, and Enterprise plans), parts of the artifact that use Claude may not work, and parts that use your connectors don't work at all. Docs and sheets are handled differently. A person you invite to a doc or sheet can ask their own Claude to work on it, within the access level you gave them: Viewer, Commenter, or Editor. If you want the client to use Claude on the shared material, a doc or sheet supports that through the client's own Claude.